**What does the `/ai-inventory` skill in claude-for-legal actually keep track of?**

The `/ai-inventory` skill belongs to the ai-governance-legal plugin in Anthropic's claude-for-legal GitHub repository, and it maintains an inventory of AI systems under the EU AI Act, one record per system. Each record carries a role, which is one of provider, deployer, importer, distributor, authorized representative or product manufacturer. Each also carries a risk tier: prohibited, high-risk, limited, minimal, GPAI (general-purpose AI) or GPAI+systemic. The skill's description says to use it when someone says "ai inventory", "add an ai system", "what systems do we have", "classify this ai system", "eu ai act register" or "ai system registry".